**The Claude Tag version setting**

Claude Tag version sets which version a scope uses, where a scope is a Slack channel, a workspace, or the whole organization. The available value is **New**, and workspaces and channels can also use **Inherit**. A third value, **Legacy (disabled)**, can't be selected. Where a scope is still set to it, mentioning Claude in a channel produces a notice or no reply instead of an answer.